**How a nested Notion block refers to the block above it**

Nesting in Notion, such as a sub-item inside a bulleted list item or the hidden content of a toggle, places one block (a unit of content) beneath another. The inner block's `parent` then identifies the outer block. In the Notion API reference of the notion-api skill, part of Anthropic's claude-tag-plugins repository, the parent type for this arrangement is `block_id`:

```json
{"type": "block_id", "block_id": "..."}
```